After a workshop, a business analyst has pages of stakeholder wishes and worries that some meaning will disappear before developers see them. Analysts at Medgate, a telemedicine provider in Switzerland and Germany, handled that handoff with Claude during the company's Claude Code pilot. According to Anthropic's case study, they used Claude to create comprehensive technical specifications from stakeholder requirements, so that nothing was lost in translation between healthcare professionals, compliance teams and developers. One analyst explained, "Claude helps us bridge the gap between medical requirements and technical implementation." The same analyst added, "It suggests edge cases we might miss and ensures our specs account for all regulatory scenarios." That second statement is the analyst's own description of working with Claude in the three-month pilot.